Signing in to other apps with Claude, a beta feature, doesn't show owners which apps their users have signed in to. On Claude Team and Enterprise plans, owners don't see a list of the apps that users entered with their Claude accounts. Each link between an app and a Claude account belongs to the user rather than the organization.